Five details need to be known before an eval runner for a Claude feature gets written. The builder should be able to name the model in use, the provider being called, the system prompt and the tools, and should know whether the result comes back as text, JSON, a tool trajectory or a file. These come from reading the code of the flow's entry point, the function, endpoint or script that takes user input and produces the output that matters.